**Q: I'm new to the Anthropic Python SDK and noticed a folder called `_vendor/httpx_aiohttp`. What is it doing there?**

That folder, `src/anthropic/_vendor/httpx_aiohttp/` in the GitHub repository anthropics/anthropic-sdk-python, holds a vendored copy of a third-party library named httpx-aiohttp. "Vendored" means that the library's code is copied into the SDK's own source tree instead of being pulled in as a dependency. The Anthropic SDK for Python uses this copy as the aiohttp-backed transport behind its `DefaultAioHttpClient`. So if you trace where `DefaultAioHttpClient` gets its aiohttp transport, you end up in that directory. A NOTICE.md file in the same folder records where the code came from and how it was changed.